**`D`-prefix patents**

A patent number with a `D` prefix, such as `D712,345`, identifies a design patent under 35 U.S.C. §171. The infringement-triage skill in the ip-legal plugin of anthropics/claude-for-legal explains that such a patent has a single claim defined by the drawings, so charting a figure as if it were a utility claim's element list is wrong doctrine. For these patents the skill tells Claude not to build a claim chart, not to run the doctrine of equivalents, and not to do element-by-element mapping.